Claude Tag's Agent Proxy is the network layer that a request from Claude goes through, for example when Claude runs `curl` in a channel. It applies a Bundle's domain entries: an allow entry that matches lets the request through, and a block entry refuses it. The entries need Agent Proxy in order to have any effect. A self-hosted environment might bypass it, in which case the allow and block entries might not govern that environment's traffic. Domain entries are managed through the Claude Tag API, which is in beta and available to Claude Enterprise organizations only.